Three tickets shipped this spring on a restaurant reservation assistant: greet diners with the current wait time in the system prompt, rewrite older chat history into a shorter form, and load tools from a new registry. Nobody connected any of them to the slowly rising Claude API invoice.

Each ticket is a typical way to break prompt caching, which reuses a prompt prefix only when its bytes match exactly. Caching failures are usually regressions and seldom bad first implementations. Caching works when it is written. Later, a change to prompt assembly, such as a new dynamic field in the system prompt, a history-rewriting feature, or a tool list that is no longer deterministic, causes a miss on every request. That can go unnoticed for months, since requests keep succeeding.

The team should re-check `usage.cache_read_input_tokens` after each such change.